Anthropic does not control which tools plugin developers make available, and it cannot verify that those tools will work as intended or that they won't change. For that reason, users are told to use plugins only from developers they trust. This caution appears on the Claude marketplace listing for Stewdio, the plugin for motion graphics, brand assets and animations.